Sofia has gathered a dozen enthusiastic people for a new Model Context Protocol (MCP) interest group, and one Core Maintainer has said she will back it. Sofia asks whether that is enough support.

It is not yet enough. An MCP working group or interest group, together with its leadership, must be sponsored by at least two Core Maintainers or by one Lead Maintainer. A single Core Maintainer falls short of that requirement. Sofia has two ways to meet it: find a second Core Maintainer willing to sponsor, or get sponsorship from one Lead Maintainer. The sponsorship covers the leadership as well as the group, so it must extend to the people who will run it. In an interest group those are the Facilitators, and in a working group they are the Leads.